A platform engineer maintains two agents built with the Claude Agent SDK for Python. One reviews dashboard screenshots, and the other works through long technical manuals. She needs to decide how much message data each should accept.

The setting is `max_buffer_size` in `ClaudeAgentOptions`, whose default is 1MB, and the Claude Cookbook advises choosing it by use case. Typical multimodal work, such as the screenshot reviewer, suits 10MB:

```python
from claude_agent_sdk import ClaudeAgentOptions

options = ClaudeAgentOptions(
    model="claude-opus-5-5",
    allowed_tools=["Read"],
    max_buffer_size=10 * 1024 * 1024,
)
```

Large document processing, such as the manual reader, calls for a higher value. She should then monitor for buffer errors and adjust the number when they appear. The Cookbook also recommends asking whether full images are needed at all, since a written description or a smaller thumbnail is sometimes enough.